**Briefing for HighQ administrators: access and audit in the Claude plugin**

*Subject.* This briefing covers what the HighQ plugin on the Claude marketplace allows in terms of access, site and user information, and audit review.

*Access model.* The plugin gives Claude read-only access to HighQ. Its listing states that this access always follows the existing HighQ permissions of the person using it. The permissions already set in HighQ are therefore the ones that apply when that person works through Claude.

*Audit review.* Administrators can use the plugin to review audit history across HighQ sites and iSheets. An iSheet is one of the kinds of HighQ content that the plugin reads, alongside files and folders. Two tools carry audit events in their names:

- `list_system_audit_events`
- `list_isheet_audit_events`

The listing assigns this audit capability to administrators specifically.

*Sites and users.* Five tools deal with sites and users:

- `get_site`
- `list_sites`
- `list_sitepurposes`
- `list_site_users`
- `list_users`

Two spellings in this group deserve attention. `list_sitepurposes` runs "site" and "purposes" together with no underscore between them, whereas `list_site_users` separates each word. `list_site_users` and `list_users` are also distinct tools, each with its own entry in the plugin's tool list.